### Piping a partner's chat messages to the agent

"So our support bot (Claude Messages API, async tools) gets messages from a partner's system, and I just drop each one in as its own `user` message. Works fine so far! Anything wrong with that while a slow call is still marked `status: "running"`?"

Change two things. Have your code label the relayed text with where it came from, and don't send it as a `user` message on its own. Outside text arriving that way can be taken for the running call's result, even if real results only travel in `tool_result` blocks. As with tool output, don't rely on Claude's reading of the partner's text to hold back a risky step such as a refund. Enforce that in your own code.